Did the agent actually finish, or did its session merely begin? For scheduled deployments, which run agents at set times on a self-hosted Claude Managed Agents server, a successful run answers only the second question. The bar for success is a started session, and a later failed model call doesn't revoke it. Confirming that the task reached its end means opening and reading the session history.